A campground-reservation assistant syncs each park's record nightly, and some syncs fail with `400`. The job sends the whole local copy, blanks and all, to the park's Claude Platform user profile (the record for that end customer) through `POST /v1/user_profiles/{id}`.

Two things in such a payload trigger the error. One is `null` for a field inside `external_user_details`: those values can be replaced but never cleared. The other is `enforcement_status` or `enforcement_actions`. Anthropic sets both, so an update containing either is rejected, and so is a create request.

Since an update changes only the fields sent, the fix is a smaller payload. In Python:

```python
client = anthropic.Anthropic()

profile = client.user_profiles.update(
    profile_id,
    external_user_details={"account_status": "suspended"},
)
```

Leave out unchanged fields, drop the nulls, and strip the two enforcement fields before sending.